One filesystem step comes ahead of launching a webhook-triggered self-hosted worker for Claude Managed Agents (beta). The worker needs a working directory that already exists on the machine running the webhook handler, and the account under which the handler runs must be able to write there. Both conditions have to hold before the handler process starts. With the Python SDK the directory is named in the call `client.beta.environments.work.worker(workdir="/workspace")`, where `client` is an `anthropic.AsyncAnthropic` instance, so a handler written that way needs a writable `/workspace`.